**Q: I changed `LOG_LEVEL` in my Claude Code cloud environment and saved, but the session I have open still uses the old value. How do I get it to update?**

That's expected in an Anthropic-hosted environment. After you edit, add, or remove a variable, an existing cloud session holds on to the values it last read until one of two things happens to its VM:

- **Restored**: the VM paused while idle, and you send a message.
- **Rebuilt**: the paused VM was reclaimed, and you reopen the session.

If you need the new value now, start a new session. You can also ask Claude to set the variable on the command it runs:

```text
LOG_LEVEL=trace npm test
```